Fourteen tools come with a Claude marketplace plugin for setting up one-to-one AI interviews. Five have names that mention interviews: `suggest_interview`, `create_interview`, `update_interview`, `get_interview` and `list_interviews`. Two mention participants (`invite_participants` and `list_participants`), and two mention an open link (`set_open_link` and `get_open_link`). The other five are `get_results`, `get_balance`, `create_top_up_link`, `list_templates` and `set_host_name`. The plugin that lists them is Qode's Tracy AI Interviewer.